Anthropic's guide "Scaling Agentic Coding Across Your Organization" rests on two stated foundations. One is insight from Anthropic's Applied AI team, and the other is the lessons Anthropic learned from its customers. From these two inputs, the guide draws its best practices for rolling out agentic coding tools, such as Claude Code, across an engineering organization.